**Writing an on-call runbook. What happens to data if our Enterprise Frontier Safeguards bucket fails, and how long do we have?**

Roughly a day, counted from when the data was sent. With Enterprise Frontier Safeguards (beta) on Claude Platform on AWS, Anthropic can't write data to your bucket for as long as the bucket isn't working. About 1 day after that data was sent, Anthropic deletes any of it that it hasn't recovered.

Because the clock starts at send time, a failure that goes unnoticed for hours has already used part of the window. Make the runbook's first action telling your Anthropic account team as soon as anyone notices the failure, without waiting until the bucket is repaired.